People concentrate on strategy and AI takes on routine transformations at the most mature stage of code modernization that Anthropic describes. Dead code removal, query optimization and refactoring to modern frameworks proceed continuously in the background, and a change in regulations prompts AI to generate compliance updates automatically. Anthropic's code modernization playbook names this stage Optimized, the last of four levels in its example maturity model.